Devon writes software for a fundraising consultancy and needs Claude to propose a few ways of approaching each appeal letter, in a form his Python code can read. His first attempt at the instruction set neither a number of ideas nor a layout.

The Claude Cookbook's orchestrator-workers recipe offers a template for the planning LLM, called the orchestrator. It sets a range, inserts the task and shows the structure to return:

```python
ORCHESTRATOR_PROMPT = """
Analyze this task and break it down into 2-3 distinct approaches:
Task: {task}
Return your response in this format:
<analysis>
Explain your understanding of the task and which variations would be valuable.
Focus on how each approach serves different aspects of the task.
</analysis>
<tasks>
<task>
<type>formal</type>
<description>Write a precise, technical version that emphasizes specifications</description>
</task>
<task>
<type>conversational</type>
<description>Write an engaging, friendly version that connects with readers</description>
</task>
</tasks>
"""
```

Devon passes this string as `orchestrator_prompt` to `FlexibleOrchestrator`, which fills `{task}` at runtime. The `<analysis>` block holds the reasoning, and each `<task>` inside `<tasks>` carries a `<type>` and a `<description>` that later go to a worker LLM.